**Q: What does my eval need to cover before the single-agent-loop skill will merge, fold or convert a subagent to a tool?**

It needs a task for every production chain (agents that run together) that includes the agents being changed, and each task must grade the end of its chain. In this skill from Anthropic's single-agent-loop-kit repository, `scripts/chain_coverage.py` checks coverage, and Claude checks the grading by reading the task. A chain with no task has no way round it.

Other expected breaks (a lost rule, a shortcut, a wrong pick, an unwanted write) are mapped to the tasks that would notice them. A gap there is the person's call. Claude recommends adding the task first. If the person proceeds without it, the gap goes in `change.md` and the check-in says the result says nothing about that break.